`forceLoginMethod` and `forceLoginOrgUUID` in managed settings can cause Claude Code to exit at startup on a machine whose administrator policy requires a Cloud gateway (Claude apps gateway) sign-in. The exit can happen when either key is set and an API credential is also present on the machine. The credentials that count are an `ANTHROPIC_API_KEY` or `ANTHROPIC_AUTH_TOKEN` variable, an `apiKeyHelper` setting, and an API key that an earlier Claude Console login saved.